**How do I ask an MCP server which tools it has? Are there arguments I have to pass?**

Send a `tools/list` request. In the Model Context Protocol (MCP), that is the method a client uses to find out what tools a server offers. It needs no parameters of its own, only the standard `_meta` fields that travel with every MCP request. There is one optional parameter, `cursor`, which is used for pagination, and a request can leave it out:

```json
{
  "jsonrpc": "2.0",
  "id": 2,
  "method": "tools/list",
  "params": {
    "_meta": {
      "io.modelcontextprotocol/protocolVersion": "2026-07-28",
      "io.modelcontextprotocol/clientInfo": {
        "name": "example-client",
        "version": "1.0.0"
      },
      "io.modelcontextprotocol/clientCapabilities": {
        "elicitation": {}
      }
    }
  }
}
```